**Which Okta server issued the token?**

Troubleshooting a refused Okta token for the Claude API starts well with two checks. First, confirm that the token comes from a custom authorization server (the built-in `default` one counts), because the Okta org authorization server cannot be used for Workload Identity Federation. Second, confirm that the URL registered with Anthropic contains `/oauth2/<auth-server-id>`, as in `https://acme.okta.com/oauth2/aus1a2b3c4d5e6f7g8h9`. Both checks target the Okta-side cause seen most often, a mismatched `issuer_url` on the federation issuer.